Order numbers at an online florist look like `A-1001`, yet the tool schema says only "string". To hint at the format, the developer keeps a separate prompt paragraph of sample calls, which drifts out of date whenever the Go tool definition changes.

The Claude API has a dedicated place for samples: tool input examples. In the Anthropic Go SDK they go in `ToolParam.InputExamples`, typed `[]map[string]any`. Each map is one example input for the tool, with keys taken from the input schema's properties.

```go
InputSchema: anthropic.ToolInputSchemaParam{
    Properties: map[string]any{"order_id": map[string]any{"type": "string"}},
    Required:   []string{"order_id"},
},
InputExamples: []map[string]any{{"order_id": "A-1001"}},
```

Here the schema declares a string `order_id`, and the example supplies one. The samples now sit next to the schema they illustrate. `InputExamples` is a plain field, so it needs no beta namespace and no beta header.